The average looked acceptable, so nobody could explain the complaints. A public library's system calls the Claude API from a patron-facing "what should I read next" box and from an overnight job that tags the catalogue, and the developer had averaged both into one response time.

One blended number across different kinds of traffic misleads, because it describes neither the patron at the screen nor the nightly job. Where the code has more than one kind, each is handled separately at three stages. Each gets its own profile of where the time goes, its own ranking of candidate changes and its own report. The results can differ sharply: streaming may be proposed for the recommendation box, which someone watches, and never raised for the tagging job, which nobody does. An application with a single kind of traffic needs no such split.